**Q: A teammate says that once a Claude Sonnet 5.5 conversation starts, removing even one old thinking block makes the API reject the rest. True?**

It depends on which block goes. Claude Sonnet 5.5 has preserved thinking, meaning the Claude API validates the `thinking` blocks you replay from earlier turns. The kept blocks must form a contiguous window of the original sequence. Suppose the conversation produced blocks 1 through 5. Keeping 3, 4, 5 is fine (dropped from the front), and so are 1, 2, 3 (dropped from the back) and 2, 3, 4 (both ends). Keeping 1, 2, 4, 5 leaves a gap, and block 4, the one following it, fails. A reorder breaks the sequence in the same way. The rule holds on every model with preserved thinking.